A log-analysis command line tool in Go lets Claude run code to count failures. Its first draft printed standard output from every result without asking whether the run had produced a result at all. On the Claude API, the non-beta `CodeExecutionTool20260521Param` on `client.Messages.New` returns an `anthropic.BashCodeExecutionToolResultBlock` in the Go SDK, and that block's `b.Content` is a union that can hold either a result or an error. Test `b.Content.Type == "bash_code_execution_result"` first. Only then read `b.Content.Stdout`, `b.Content.ReturnCode` and the generated files in `b.Content.Content`. Any other type means an error, found in `b.Content.ErrorCode`.

```go
// inside: switch b := block.AsAny().(type)
case anthropic.BashCodeExecutionToolResultBlock:
    if b.Content.Type == "bash_code_execution_result" {
        fmt.Println("stdout:", b.Content.Stdout, "exit:", b.Content.ReturnCode)
        for _, output := range b.Content.Content {
            fileIDs = append(fileIDs, output.FileID)
        }
    } else {
        fmt.Println("error:", b.Content.ErrorCode)
    }
```